**Q: Is Claude Sonnet 4.6 still usable, or has it been shut off? I saw it called "legacy" and got nervous.**

You can still use it. Claude Sonnet 4.6 has the lifecycle status "Active (legacy)", which means the model remains available even though it is no longer the current Sonnet. That position now belongs to Claude Sonnet 5.6, and Anthropic suggests that anyone on Claude Sonnet 4.6 consider migrating to it. The legacy label describes where the model sits in the lineup and does not mean it has been retired. For the move itself, Anthropic publishes a Claude Sonnet 5.6 migration guide that covers what changes when coming from Claude Sonnet 4.6.